A 404 or an HTML response from `/oauth/token` during Zoom Team Chat authentication has a suggested fix: send the request to `https://zoom.us/oauth/token`, which is Zoom's OAuth token URL. Its companion, the authorize URL, is `https://zoom.us/oauth/authorize`. Both addresses and the fix come from the "OAuth endpoint sanity check" in `build-zoom-team-chat-app`, a skill of the Zoom plugin in Anthropic's knowledge-work-plugins GitHub repository.